For servers that all run on one host, a directory can hold the Files API contents of a self-hosted Claude Managed Agents deployment. Make sure that the directory exists first, because the configuration expects an existing path. Two settings then complete the setup: `files.store.backend: directory` selects this kind of store, and `files.store.directory.path`, whose environment variable is `CMA_FILES__STORE__DIRECTORY__PATH`, gives the location.